**Q: After `/claude-api build-eval`, I want to see which cases failed and read what Claude said in each. Should I write a parser for `results.jsonl`?**

There's no need. Per-case results are meant to be read in `.claude/hillclimb/<flow>/report.html`, which is the deliverable of the workflow. The raw `results.jsonl` is an implementation detail.

The report is useful even before you have anything to compare. When the baseline is the only variant on disk, it renders as a pure eval viewer: a per-case table plus click-through transcripts, so you can go from a failing row to its conversation. If your report came from the lite builder, `build-report-lite.mjs`, those transcripts are links to the trace files.